# Decision guide: which key lists plugin marketplaces, and for which organization

List Plugin Marketplaces (`GET /v1/organizations/plugin_marketplaces`) in the Claude API returns the marketplaces that hold Plugins. It is limited to Claude Enterprise organizations that do not have HIPAA readiness enabled. The right key depends on whose marketplaces you need.

**You need only the organization the key was created in.** Any accepted credential fits: an Admin API key with `read:plugins`, an Admin API key with `read:org_audit`, or a Compliance Access Key with `read:compliance_org_data`. Choose the Compliance Access Key only if the Compliance API is enabled, since its scope is refused otherwise.

**You need a child of a parent organization.** Use a `read:org_audit` or `read:compliance_org_data` key that was created for all of the parent's linked organizations, and put the child in the `organization_id` query parameter. A `read:plugins` key does not qualify. Keys outside that parent-wide group can supply nothing but their own organization's ID.

**Your key has no organization of its own.** Include `organization_id` in every request.

| Value of `organization_id` | Result |
|---|---|
| Neither a UUID nor an `org_`-prefixed ID | 400 |
| An organization that is not a child of the key's parent | 404 |
| An organization where the Plugins API is unavailable | 404 |
| Another organization, sent with a key that is not parent-wide | 404 |

**You plan to sweep many children.** The limit of 300 requests per minute is counted for the organization in which the key was created, or for the parent if the key has no organization of its own. It is one allowance covering every Plugins API `GET` and validation request, so pace the sweep together with your other Plugins API reads.